The Claude Security GitHub Action comes with a list of things that its workflow must avoid. Do not use `pull_request_target`, `uses: ./...` or `services:`, and do not start a server in the job. Further rules apply to `claude_args`, the input that adds arguments for Claude Code after the action's own: pass no `--settings` there, and allow no git command, no `Skill` tool and no GitHub MCP tool.